**Design note: how configuration reaches the MCP Gateway**

In MCP Tunnels, now in private beta, the MCP Gateway is the Anthropic-provided component that terminates inner TLS, validates upstream IPs and routes Claude's requests to your private MCP servers. It reads a config file, and the two reference deployments deliver that file in different ways.

With the Helm chart, you edit the values file. The chart forwards each field under `gateway.config.*` into the gateway's config. Typical edits are `log_level`, `upstream.allowed_ips`, and `upstream.tls` when a route uses `https://`. When a setting points at another file, as `upstream.tls.ca_file` does with a CA bundle, two more values mount it: `gateway.extraVolumes` and `gateway.extraVolumeMounts`.

Under Docker Compose, you write the config yourself as `config/mcp-gateway.yaml`. The `mcp-gateway` service, which runs the `us-docker.pkg.dev/anthropic-public-registry/images/mcp-gateway` image, mounts `./config/mcp-gateway.yaml` at `/etc/mcp-gateway/config.yaml` and `./tunnel-data` at `/data`. Both mounts are read-only.

The location of the tunnel domain also differs. A Helm deployment's setup Job stores it in a Kubernetes Secret, and you need the value to configure MCP servers in Claude:

```shell
kubectl get secret mcp-tunnel -n mcp-tunnel \
  -o jsonpath='{.data.tunnel-domain}' | base64 -d
```

In a Compose deployment the domain is a file written during provisioning, read with `sudo cat tunnel-data/tunnel-domain` and entered as `tunnel_domain` in the gateway config.